**Anthropic Java SDK 2.70.0 and 2.71.0**

Version 2.71.0 of the Anthropic Java SDK (2026-10-09) added workflows, multiagent configuration and thread status filtering to Managed Agents. It also added types for the Chat and Cowork unified analytics metrics. The client gained `options()`, which reads a client's configured options, and its single-argument factories began accepting nested union values. One day earlier, on 2026-10-08, version 2.70.0 had added getters and builders to the structured output classes.